**Decision Guide: Using AI for Customer-Facing Retail Content**

Anthropic's Enterprise AI Transformation Guide for Retail supplies material for four questions a retailer can ask before publishing AI-generated content.

**What is the expected benefit?** The guide counts operational efficiency in content creation and customer service among AI's opportunities. The others are significant productivity gains, fewer markdowns through inventory efficiency improvements, and higher conversion and lifetime value from personalized experiences.

**Which challenges apply?** Maintaining brand voice and quality standards bears most directly on content. The guide's remaining challenges are customer privacy, integration complexity across fragmented systems, and building AI capabilities where deep technical expertise is lacking.

**Why might staff doubt the project?** Marketing automation that generated off-brand content is one of five past disappointments that, in the guide's view, make skepticism legitimate. The list also has platform migrations in e-commerce that disrupted peak-season sales, "omnichannel" systems that brought more integration problems than solutions, personalization engines that suggested irrelevant products, and inventory systems showing phantom availability.

**Which controls fit the content?**

- If it is a product description, marketing material or social media content, apply the guide's four brand safety practices. Set up approval workflows for customer-facing outputs, define brand voice guidelines and examples for AI training, watch for off-brand content or inconsistent messaging, and score the quality of what the AI produces.
- If it makes a marketing claim, the guide says FTC requirements demand that the claim be accurate.
- If it includes an endorsement, disclose it. If it is sponsored content, make that transparent.
- If it is marketing content of any kind, have a human review it before publication. The guide also recommends clear brand guidelines for AI that prevent inaccurate product claims or synthetic reviews.